# When customer-owned storage needs your Anthropic account team

Customer-owned storage is the part of Enterprise Frontier Safeguards (EFS, in beta) that keeps a workspace's Sealed Safety Data in a bucket in your own cloud account. Administrators can fix most setup problems themselves. The four situations below are ones where the account team has to be involved.

**Four hours pass with no new objects.** A workspace that had no bucket usually starts using yours within 10 minutes, although it can take longer. If the change also turns off Anthropic Human Review, that part can take up to 2 hours, and Anthropic's review team might still review the workspace's data in the meantime. Both delays are expected. Get in touch if nothing new has appeared under `slab/` or `safeguards-data/slab/` 4 hours after the change.

**The bucket already serves another workspace.** New objects under those prefixes then don't show that the latest workspace's change took effect. Ask the account team before you send real traffic through that workspace.

**`storage_not_attachable` comes with an unexpected reason.** This Admin API attach error has two causes that you can fix: the bucket isn't activated, or `external_storage_id` doesn't name External Storage (Anthropic's record of your bucket) in your organization. Activate the bucket or correct the ID, then send the request again. A `message` that gives any other reason is a matter for the account team.

**Create Workspace returns `grant_required`.** No workspace was created, because an Anthropic approval that covers only specific workspaces doesn't extend to a new one. An organization with Legacy Zero Data Retention (ZDR) contacts the account team. Any other organization creates the workspace without a bucket, asks the account team to have it approved, and attaches the bucket afterward.